**An operator-paid request with no beta header**

An app that uses Linked billing (beta, Claude API) can pay for a customer's request itself through the regular, non-beta messages method. It names the customer's user profile and omits `billing_policy`, the field that selects the payer. This Python SDK call to `claude-opus-5-6` does that:

```python
import anthropic

client = anthropic.Anthropic()

message = client.messages.create(
    model="claude-opus-5-6",
    max_tokens=1024,
    messages=[{"role": "user", "content": "Hello, Claude"}],
    user_profile_id="uprof_01HV9Z",
)
```

Because the body has no `billing_policy`, sending the `user-profiles-billing-2026-10-01` beta header is optional here.